**Q: A colleague says plugin-dev comes with a template for getting beta testers to score a slash command from 1 to 5. Is that true?**

Your colleague is right. The command-development testing guide in the plugin-dev plugin (anthropics/claude-plugins-official) recommends user acceptance testing of Claude Code slash commands by recruiting testers, and it supplies a template titled "Testing Guide for Beta Testers". Its three scenarios are each rated 1-5:

1. Basic usage, `/my-new-command`, is rated for clarity.
2. Use with arguments, `/my-new-command arg1 arg2`, is rated for usefulness.
3. The error case, `/my-new-command invalid-input`, is rated for its error message.

Four feedback questions follow, asking whether the command was easy to understand, whether the output met expectations, what the tester would change, and whether they would use the command regularly.